# Worked example: a report-writing agent on Claude Managed Agents, from files to output

A developer wants a hosted agent that writes one summary report. In Claude Managed Agents, the pieces are an agent definition, an environment (the sandbox configuration), and a session, which is a single run.

**Define and sync.** She writes `agents/reporter.md`, with YAML frontmatter for the settings and the system prompt as the body, and `environments/reporter.yaml`. Both are kept under version control. She syncs them with the `ant` CLI:

```sh
ant apply agents/reporter.md environments/reporter.yaml
```

Afterward `claude-lock.json` holds the new agent and environment IDs, and she copies them into her app's config.

**Run.** Her client creates a session, opens the event stream, and then sends `user.define_outcome` with a rubric, because the job is a single deliverable.

**Track usage.** She wants to know what the run consumed. Usage is reported on `span.model_request_end` events, so her loop saves the usage from each one it sees.

**Stop.** A `session.status_idle` event arrives with a `stop_reason` that is neither `requires_action` nor `budget_reached`. That is a terminal stop, and the loop breaks. A `session.status_terminated` event would have ended the loop as well.

**Collect the report.** The report is an artifact, and session artifacts land in `/mnt/session/outputs/`. To find it from outside the sandbox, she lists files with the session's ID as the scope:

```
files.list({scope_id: session.id, ...})
```